The developer of a customer-support agent for a bike retailer has a bucket migration planned for tonight. The workspace has an open case from Anthropic awaiting a reply, and she intends to switch buckets first and drop in her response tomorrow.

The order should be reversed. Her Amazon S3 bucket is customer-owned storage for Enterprise Frontier Safeguards (EFS), a beta feature of Claude Platform, and the open item is a Safety Case. Before a workspace's bucket is changed or removed, its open Safety Cases need a response, and the change has to wait until they close. If the bucket is changed or removed first, Anthropic might not read the response file. She should respond, postpone the migration until every open case in that workspace has closed, and then select the new bucket.